A lawyer in private practice has spent the day inside one client's file and now wants to think about his general approach to board work, with no particular client attached. He does not want to close anything, since the engagement is still running. The corporate-legal plugin in Anthropic's claude-for-legal repository has a subcommand for detaching from whichever matter is active:

```
/corporate-legal:matter-workspace none
```

The matter-workspace skill tells Claude to set the `Active matter:` line in the practice-level CLAUDE.md, the file holding the practice profile, to `none — practice-level context only`, and to confirm with the user. Because that line is the single source of truth for the active matter, editing it puts him at practice level. The subcommand takes no slug, the short name that `new`, `switch` and `close` use to identify a matter.